Novus, Pendo's product for detecting and fixing usability issues, addresses a feedback loop that is not keeping up with shipping speed, according to Chief AI Officer Zain Lakhani. He said product managers now code, and developers using AI coding tools ship faster, so a lot of code reaches production without the user acceptance testing it would have received before. Lakhani said Pendo's approach is not to slow anyone down. Pendo wants to see how users respond after a release and try to optimize within minutes.